Where does each field of a Claude API error response end up in Python? The text in `error.message` becomes `api_message`. The value of `error.type` becomes `type`. The optional `error.details` becomes `details`, and the optional `error.details.error_code` inside it becomes `error_code`. The HTTP status is in `status_code`, while `request_id` keeps its name. All of these are attributes of `anthropic.APIStatusError` in the latest Python SDK.

```python
client = anthropic.Anthropic()

try:
    client.messages.create(
        model="claude-opus-5-6",
        max_tokens=1024,
        messages=[{"role": "user", "content": "Summarize photosynthesis."}],
    )
except anthropic.APIStatusError as e:
    print("message:", e.api_message)
    print("code, if any:", e.error_code)
    print("request:", e.request_id)
```